`seedReadState(path, mtime)` is a method on the TypeScript Agent SDK's `Query` object that marks a file as already read, so a later Edit doesn't fail with `File has not been read yet`. The `mtime` argument is the file's modification time at the earlier read, in whole milliseconds since the epoch. Claude Code skips the mark if the file changed on disk after that time, and the promise resolves either way. The method requires TypeScript SDK v0.2.83 or later.

```typescript
seedReadState(path: string, mtime: number): Promise<void>;
```